`anthropic.MessageBatchNewParams`, `anthropic.MessageBatchNewParamsRequest` and `anthropic.MessageBatchNewParamsRequestParams` nest inside each other when the Anthropic Go SDK builds a batch for Claude's Message Batches API. The outer type holds `Requests`, a slice of the middle type. Each middle value holds a `CustomID` string and a `Params` field of the inner type, which is the request body.

```go
params := anthropic.MessageBatchNewParams{
    Requests: []anthropic.MessageBatchNewParamsRequest{
        {
            CustomID: "review-17",
            Params: anthropic.MessageBatchNewParamsRequestParams{
                Model:     "claude-opus-5-6",
                MaxTokens: 16000,
                Messages: []anthropic.MessageParam{
                    anthropic.NewUserMessage(anthropic.NewTextBlock("Summarize this review: fast delivery, torn box")),
                },
            },
        },
    },
}
```